**Will fetching a memory by ID give me metadata only?**

*A teammate says every memory read in Claude Managed Agents defaults to metadata, so I should always add a `view` argument. True for a single fetch as well?*

Your teammate is generalizing from `memories.list`, whose default is `view="basic"` (metadata only). The single-memory call behaves differently: `retrieve` defaults to `view="full"`, so the text arrives in `mem.content` with no `view` argument. Using the Python SDK:

```python
mem = client.beta.memory_stores.memories.retrieve(memory_id, memory_store_id=store.id)
print(mem.content)
```

`memory_id` is the memory's `mem_...` ID, and the store's ID goes in the `memory_store_id` keyword. The `view` parameter matters mainly on list endpoints. Memory stores are in public beta under `agent-memory-2026-07-22`, a header the SDK attaches for you.